**I'm in New Zealand, keep my accounts in MYOB, pay suppliers overseas and need a website. Am I right that Claude for Small Business has integrations for those jobs?**

Yes, and partner statements describe each one. MYOB's integration, by its statement, helps ensure the insights and actions businesses receive are grounded in the financial and operational records they already rely on, for Australian and New Zealand businesses. Airwallex's statement says simple prompts let an owner accept payments, convert currencies to pay global suppliers, and manage cash flow. Wix says it is bringing its website builder and business platform into Claude for Small Business so users can build a website and manage their business where they already work.